**Q: How does the browser toolset in Claude's beta Messages API press the mouse button and keep holding it, say for a drag I want finer control over?**

That is the `left_mouse_down` action. It presses the left mouse button at a viewport coordinate and holds it there. Pairing it with `left_mouse_up`, which releases the button, produces a custom drag. Its input has a `target` and an optional `tab_id`. The `target` is a `BetaBrowserCoordinateTarget`: a point in viewport pixels, where `x` counts from the left edge and `y` counts from the top edge, in the same frame as a full-viewport screenshot. An input for `left_mouse_down` looks like this:

```json
{
  "target": { "type": "coordinate", "x": 120, "y": 340 }
}
```